**Q: `claude-haiku-4-5` vs `claude-haiku-4-5-20251001` on the Claude API: two models or one?**

One model, Claude Haiku 4.5, under two names. The longer string, `claude-haiku-4-5-20251001`, is a pinned snapshot and is the model's Claude API ID. The shorter string, `claude-haiku-4-5`, is a convenience alias, and it resolves to that pinned snapshot.

Model IDs, aliases and pinned snapshots are the ways Claude models are addressed. To learn how they work, read the Model IDs and versioning page of the Claude Platform documentation: https://platform.claude.com/docs/en/about-claude/models/model-ids-and-versions. Other platforms can use their own strings for the same model. On Claude Models on Google Cloud (Google managed), for instance, Claude Haiku 4.5 is `claude-haiku-4-5@20251001`.